**What's the feature for watching tool arguments arrive?**

*I defined a tool that takes a long SQL migration script as input. The UI sits frozen until Claude has written all of it. Is there a name for streaming that part?*

It is eager input streaming, documented for the Claude API as fine-grained tool streaming. It applies to user-defined tools like yours and lets the application show a long tool input while the model is still writing it, so the script can appear progressively.

Plan for one failure case: the input can arrive as invalid JSON. Your code has to handle that before running the tool, rather than passing the input straight to execution. Displaying the script early is fine; applying a migration you couldn't reverse should not be among the early actions.